# Worked example: one runner class starts losing jobs

This walkthrough applies the runner-infra triage reference from Anthropic's anthropics/oncall-kit repository, whose content is fictional and set in an invented "webshop-CI" universe. Suppose CI jobs on one class of runner (the machines that execute jobs) begin and then fail partway through.

Two of the reference's four symptoms match: jobs starting and then dying mid-run (OOM, disk, network), and one runner class unhealthy while others are fine. The other two, jobs queued without starting as queue age climbs and capacity errors from the cloud provider over an unavailable instance type, are absent.

Scoping comes first, using the metrics capability:

```
(query: {{metrics}} → runner.queue_age by class, runner.available by class)
```

Only one class looks wrong, which directs attention to that class's image, instance type or pool config. Had every class been affected, the scheduler or the provider would be the suspects.

The job summaries resemble test failures. The reference warns that out-of-memory (OOM) and disk-full failures pass equally well for test failures and for "runner flakiness", so it calls for one dead job's full log. Here the log shows an OOM, and the timeline shows that this class's image was updated in the window.

That pairing usually means the new image raised the memory floor. The step is to propose pinning the previous image and to route the matter to the image owner. A pin should take effect in one pool-recycle, roughly 20 minutes. Jobs still dying afterward would clear the image, and the first checks would be repeated with the scheduler ruled in.